**Narrowing `acme/*` to `acme/api` was refused, and my other edits are gone too**

*The Bundle already covered that repo through the wildcard, so why is it being checked?*

The Claude Tag API (beta, Claude Enterprise organizations only) treats an entry as added whenever a current read doesn't return it in the same list. Your read returned `acme/*`, so `acme/api` is an addition. A name that only an earlier read returned counts as one too. Each added entry must be in a connected GitHub organization, and if it names a single repository, the GitHub App must reach that repository. Your other edits weren't saved because Update Bundle Repositories stores nothing when it refuses any entry. Fix the refused entry and resend the whole request.